**Q: I heard there's a no-cost course on deploying Claude on Google Cloud, and that you get a certificate at the end. True?**

A: Yes on both counts. Anthropic's Claude on Google Cloud page lists a complimentary certification course among its training resources, and learners earn a certificate upon completion. The course teaches how to deploy Claude on Google Cloud from setup to production. It covers three named topics: building agents, implementing tool use, and setting up RAG (retrieval-augmented generation). The certificate depends on completing the course.